Visibility is the fifth of the five rollout decisions in Claude Academy's course on deploying Claude Enterprise. It covers two questions. The first is what happened, which an organization handles by setting up a record of activity. The second is whether the rollout is meeting its objective, which admins answer by reading adoption signals, meaning the analytics numbers that report what members actually do with Claude.